**Can an MCP tool's hints change from one call to the next?**

*One of my server's tools is read-only for some calls and destructive for others. Is anyone working on letting Model Context Protocol annotations vary per call?*

That idea is called runtime annotations, meaning annotations that change between invocations of a tool. The charter of the MCP Tool Annotations Interest Group lists, among its open questions, whether runtime annotations should be added to the protocol. It is posed as a question with no stated answer.

The group also assesses today's hints (`readOnlyHint`, `destructiveHint`, `idempotentHint`, `openWorldHint`) and gathers real use cases from server authors, so a case like yours is in scope. Its output is recommendations only. Any change to the specification would be made through the SEP process.